**The `type` field of `OrganizationInfo`**

`type` is a field of `OrganizationInfo`, the object that the Claude API endpoint `GET /v1/organizations/me` returns to describe the organization associated with the authenticated API key. The field holds the object type. For organizations its value is always `"organization"`, and `organization` is also the field's default. In a response it appears like this:

```json
"type": "organization"
```